The Claude API is the only place where the zero data retention (ZDR) eligibility list requests work (beta `platform-efs-attestation-2026-11-05`). A company on a cloud platform sends them from its organization on the Claude API. One that can't use the API asks its account team for the file and for the version's ID. The CSV is downloaded once per version, not once per customer. An organization gets up to five downloads a minute, and going over returns a 429 error that calls for a 60-second wait.